Every click from an embroidery shop's agent lands above and to the left of the thread color it meant to pick. The shop's application reduces its screen captures to two-thirds size before sending them, then passes the returned numbers straight to the mouse.

Claude's computer use toolset, `computer_toolset_20260801`, works in screenshot pixels. Each `coordinate`, `start_coordinate` and `region` value refers to the full-display screenshots that the application returns, with the origin at the top left. An application that scales screenshots down has to scale Claude's coordinates back up before applying them to the real display. At two-thirds size that means multiplying by 1.5, so `[400, 200]` becomes `[600, 300]` on the monitor.

The same pixel space covers the position that the `cursor_position` member reports. A real pointer at `[600, 300]` would be reported in screenshot pixels as `X=400, Y=200`.